A maintainer of several Ruby projects is reviewing a colleague's patch to the Anthropic SDK for Ruby. The patch touches three kinds of files, and he wants to know which program decides how each should look.

The anthropics/anthropic-sdk-ruby repository divides the work between two tools. For `*.rb` files it uses rubocop, which handles both linting and formatting. For `*.rbi` and `*.rbs` files, the ones verified by the library's type checkers, it uses syntax_tree, whose stated job there is formatting both kinds.

So a style question about a `*.rb` file goes to rubocop, and a layout question about a `*.rbi` or `*.rbs` file goes to syntax_tree. To format and fix all lint issues automatically, the repository offers:

```bash
$ ./scripts/format
```